Site offices come and go at a civil engineering contractor. Its network inventory system knows every office address, yet someone retypes each change into a Claude settings page, and new offices stay blocked from the estimating assistant until that happens.

This is the case for the IP allowlist Admin API, a beta part of Claude Platform's Admin API. An IP allowlist that is on blocks requests from an address until someone adds it, and the API lets the systems that manage an organization's networks do the adding. The inventory system can add a new office's address, remove ranges for finished projects, or just read the list for an audit. It reads with `GET /v1/organizations/ip_allowlist` and writes with `POST` to the same path, sending `anthropic-version` and `anthropic-beta: admin-ip-allowlist-2026-10-22`. Each write replaces the whole list, and the API can't turn the allowlist on or off.